Which should be updated first, the connection pooler or the agent servers? A developer behind a restaurant reservation assistant faces that question while planning a move to release 0.20.0 of self-hosted Claude Managed Agents. Her servers reach the database through PgBouncer, a connection pooler, set to transaction mode.

Neither order is safe while that mode stays on. In transaction mode, release 0.20.0 needs PgBouncer 1.26 or later; on an older PgBouncer, agents' sessions can end permanently. The old release, however, can stall behind PgBouncer 1.26 or later. The same applies to Azure's built-in PgBouncer.

The way out is to leave transaction mode before upgrading, while the old release still runs, by switching to a direct database connection or to PgBouncer's session mode. Requests can fail during the switch, so she schedules it for a quiet time, after the restaurants have closed.